A recruiting agency's script counts the recipients of each Claude add-on that an employee built. Its loop quits at the first batch containing no rows, and the developer wonders whether that stopping rule is safe.

It is not. In the Plugins API for Claude Enterprise organizations, `GET /v1/organizations/plugins/{plugin_id}/shares` returns `plugin_share` objects in `data`, next to a `next_page` field. Each share records someone the owner of a member-owned plugin shared it with. An empty page is the whole list only if `next_page` is `null`, so the loop should test that field.

With the Python SDK, iterating over the result fetches more pages as needed:

```python
client = anthropic.Anthropic()

count = 0
for share in client.organization.plugins.shares.list("plugin_01Mr2wP7sU3aJ8vX5cY6nS9t"):
    count += 1
print(f"shares: {count}")
```

The request needs an Enterprise Admin API key with the `read:plugins` scope.